Priya, a purchasing analyst, gets a supplier price list as a PDF. She needs the descriptive text, and she needs the price grids row by row rather than as a jumble of words.

For this, the research-agent demo's `pdf` skill (anthropics/claude-agent-sdk-demos) turns to pdfplumber, the Python library it uses for text and table extraction. The file is opened in a `with pdfplumber.open("document.pdf") as pdf:` block. On each page, `page.extract_text()` extracts the text with its layout, and `page.extract_tables()` returns the tables found on that page, each of which can be looped over one row at a time.

```python
import pdfplumber

with pdfplumber.open("document.pdf") as pdf:
    for i, page in enumerate(pdf.pages):
        print(page.extract_text())
        tables = page.extract_tables()
        for j, table in enumerate(tables):
            print(f"Table {j+1} on page {i+1}:")
            for row in table:
                print(row)
```